**What exactly is Claude Startups? Is it a product or some kind of membership?**

It is a membership program. Claude Startups is Anthropic's program for early-stage founders who are building on Claude. Founders who become members get access to three kinds of things: offers, tools, and events, all meant to help them run their business using Claude. The offers come from companies building with Claude, and the events include hackathons and community meetups. The program has cohorts, and Anthropic's program page says the current cohort is full, so new applications are not being accepted right now.